Levels 1, 2 and 3 of an html-plan page are the three tiers below the Title in the plan's tree of claims. Level 1 answers "What can someone now do or see?" and is shown as a UI mockup or a state machine. Level 2 answers "How does that work?" and is shown as a call stack, a schema or a snippet. Level 3 answers "Where?" and is shown as the code. The html-plan community plugin places all three on one HTML page.